A parking-app developer was just promoted to Workspace Admin for the project that reads permit applications. He expected the new title to let him issue a credential for an unattended background worker, plus one key that works across all of the company's projects. Neither comes with it.

Claude Platform decides key creation at two levels. The workspace roles Workspace Limited Developer, Workspace Developer and Workspace Admin each allow two key types in that workspace: personal keys and legacy workspace keys. The Claude Code workspace is an exception, because Claude Code mints per-user keys there at sign-in and keys can't be created in it manually from the Console.

Service account keys, keys for the default workspace and keys scoped to the organization depend on the member's organization role instead. Both credentials he wants fall in that group, so his organization role, and not his workspace promotion, is what to check.